**Giving Claude a new capability without touching `tools`**

A user enables a plugin halfway through a session, and its tools need to reach Claude. On a model with preserved thinking, inserting non-deferred tools into the `tools` parameter would invalidate the thinking so far. The Claude API application instead appends a system message holding a `tool_addition` block and sends the beta header for its case. A newly connected MCP server is handled identically. To withdraw a tool, the appended system message holds a `tool_removal` block, again with the applicable beta header.